Should a coding assistant, an agent or a document pipeline built without thinking switch to Claude Sonnet 5.6? The recommendation is yes, with one sizing adjustment. Thinking on Claude Sonnet 5.6 consumes output tokens, so the Messages API request needs roughly 16,000 more of them at `low` effort. A limit of 4096 becomes about 20000, for example. The parameter to raise is `max_tokens`, written `MaxTokens` in C# and Go and `maxTokens` in Java and PHP.